A ride-queue app for a theme park is splitting its Ruby backend into services written in Rust, Go and C#. Each service must save new notes for the park's guide agent, and the Go engineer can't find a method called `Create`.

These notes are memories in a Claude Managed Agents memory store (beta), and the creating method varies by SDK. Python and Ruby call `client.beta.memory_stores.memories.create()`. Rust chains methods as `client.beta().memory_stores().memories().create()`. Go uses `client.Beta.MemoryStores.Memories.New()`, whereas C# uses `client.Beta.MemoryStores.Memories.Create()`.

Create doesn't overwrite, so edits need the update method, and here Go and C# agree: both call `client.Beta.MemoryStores.Memories.Update()`. Both also capitalize the fields, writing `Path` and `Content` where Python and Ruby write `path` and `content`.